A platform engineer at a game studio hears from teammates that an operation in a plugin's command-line tool behaves under stricter rules than it did last week. She wants to find out whether an admin changed a limit, and on which tool.

The Compliance API's activity feed logs this as `cli_plugin_exec_policy_updated`, recorded when an admin sets or clears the per-op permission ceiling, meaning the maximum permission for one operation, for a plugin CLI.

```
GET /v1/compliance/activities?activity_types[]=cli_plugin_exec_policy_updated
```

To locate the change she reads `cli_name`, the CLI's name as declared by the plugin manifest; `marketplace_id`, the marketplace that owns the plugin; `plugin_id`; and `plugin_name`, the plugin's name within its marketplace. `op_name` names the operation. When `op_name` is `'*'`, the admin changed the per-CLI default and not a single named op, so she checks those records as well.